A knitter sells the same beanie in three colours and two sizes. The adult size costs more than the child size, and she has different quantities of each on her shelf. She wants one shop entry for all six versions, with the right price and count on each.

The `add-options-and-sizes` skill, part of the Create Listing for Etsy plugin in the Claude marketplace, fits this case. It sets up options such as size, colour or style on an Etsy listing, and it gives each combination its own price and stock. For the beanie, the options are colour and size, so every pairing of a colour with a size carries a separate price and stock figure. The skill is meant for use when a seller wants variations, sizes, colours or different prices in one listing.